**Installs code in a way the directory can’t check, as a warning**

**Installs code in a way the directory can’t check** can appear as a warning in Claude plugin directory validation when an MCP or LSP server's own `command` runs a package with no lockfile. For an organization with Verified status, the plugin can be submitted without fixing it. A lockfile in the root of the plugin folder that pins every package is recommended for a server's `command`, whereas hooks, skills, and scripts require one.